What a user asked, what the assistant replied, and what tool activity took place can all be read back through Anthropic's Compliance API. The definitions of those tools cannot, and neither can the MCP server configuration, the thinking blocks, or any images and other binary content. These limits describe the session transcripts that the API returns, and they hold whether the session was local (on a user's machine) or remote (in the cloud).